The tenant portal's Analytics page in Claude for Government changed in several ways in release 2026.12.16.1. It began showing one table at a time, picked under **Group by**. It gained usage and estimated spend by member and by day, for ranges of up to 31 days. Its organization selector started taking effect when **Apply** was clicked, and it stopped selecting all of a billing account's organizations in one step.